Choosing a Claude model for an application that must call Model Context Protocol (MCP) servers in a private network? Haiku options are `claude-haiku-4-5-20251001` and `claude-haiku-5-5`. Sonnet options are `claude-sonnet-4-6`, `claude-sonnet-5`, `claude-sonnet-5-5` and `claude-sonnet-5-6`. Opus has seven: `claude-opus-4-5-20251101`, `claude-opus-4-6`, `claude-opus-4-7`, `claude-opus-4-8`, `claude-opus-5`, `claude-opus-5-5` and `claude-opus-5-6`. Mythos offers `claude-mythos-preview`, `claude-mythos-5`, `claude-mythos-5-1` and `claude-mythos-5-2`, and Fable offers `claude-fable-5`, `claude-fable-5-1` and `claude-fable-5-2`. These are the supported models for MCP tunnels on Claude Platform, a research preview.